Extracted text is the form in which claude.ai stores some documents attached to chats, for example Word files, PowerPoint files, and some PDFs. For such a document, the Compliance API's file content endpoint for Claude Enterprise returns that text under the original file name, and the original document can't be obtained through the Compliance API. Images have a similar caveat, because they can be served as a processed copy instead of the uploaded bytes.